**I worked out the MCP freeze deadlines by counting back from release day. Can I rely on my arithmetic?**

Treat the result as an estimate. SEP-3398, accepted on 2026-10-14, expresses every Model Context Protocol release milestone in calendar months before release, including half-month intervals such as 2.5 months for the soft freeze and 1.5 months for the SDK beta. These offsets set planning targets and nothing more. The published release calendar defines the exact dates and deadlines, so if your calculated date and the calendar disagree, follow the calendar. The release date you counted back from is also only generally the last Tuesday of March or September, and release managers confirm it in the same calendar.